A Claude Desktop window left in front on an idle device can keep a downloaded update waiting until the update force-installs. Administrators of third-party (3P) deployments can shorten that hold with an hour count between 1 and 72: 1 ends it as soon as the device is idle, while 8 ends it after roughly 7 hours. Counts higher than the force-install deadline in `autoUpdaterEnforcementHours` change nothing. The key for the hold is `autoUpdaterIdleRestartHours`, added in version 18.57950.0.